**Q: Didn't KPMG only start working on AI in the last three years or so?**

No. In a November 2026 interview with Anthropic, Todd Lohr, KPMG US Vice Chair and Head of Client Technology & Innovation, traced the firm's AI work back ten years and described three phases. A decade earlier, KPMG was focused on predictive analytics, machine learning, and very bespoke applications of large language models (LLMs) for clients. The last three years were the second phase, marked by bringing general intelligence to both clients and the KPMG workforce. Lohr called the present "another pivot point," where the strategy is to embed KPMG's industry and domain knowledge, such as tax and legal, into AI platforms and products.